**Should I just brainstorm grading criteria from scratch for a Claude Managed Agents outcome, or is there a better route?**

There is often a better one: start from an example. An outcome (beta) needs a rubric, the markdown document of criteria that a grader uses to score the agent's artifact. If you have none, give Claude a known-good artifact, such as a finished CSV export that you would accept as is. Ask Claude to analyze what makes that content good, then convert the analysis into rubric criteria.

This middle-ground method often produces better results than writing criteria with no example to start from. Keep the resulting lines explicit and gradeable, because the grader scores each one independently.